GC AI addresses what Anthropic's case study on the company calls a persistent ratio problem. At midsize and enterprise companies, each in-house lawyer supports dozens of internal stakeholders, all with competing deadlines, and even straightforward questions can require hours of research and writing before a useful answer is ready. As an illustration, the case study notes that at one company a solo lawyer using GC AI supports $8 billion in revenue.